**Telling the rule from the Bundle in a Claude Tag response**

Two identifiers come back after a network rule is added to a Claude Tag Bundle through the Claude API's beta Create Bundle Domain call. One, such as `capp_011CZkZjLP1cWxj5EtMmdgbq`, points to the Bundle that holds the rule. It is returned as `bundle_id` and has the same prefix as the value in the request path. The other, such as `apr_01SvpyRQK3nN6eH9uhRA7n1q`, belongs to the newly created rule. That second value is the Bundle Domain's `id`, recognizable by `apr_`.